Knowing which Claude model consumed the most tokens doesn't settle an argument at a publishing house, where the editing tool and the audiobook-script tool use the same model and each team blames the other. The usage endpoint of the Usage and Cost Analytics API, `GET /v1/organizations/analytics/usage`, can slice along other lines. Besides `model`, its `group_by[]` dimensions include:

- `api_key_id`
- `workspace_id`
- `service_tier`, which reveals traffic already on the batch tier
- `context_window`

If each tool has its own API key, `group_by[]=api_key_id` shows who used what; if each has its own workspace, `group_by[]=workspace_id` does. A key shared by both tools blends their traffic. One exception matters: a Claude Enterprise organization can't split by API key, workspace or service tier, so those three dimensions wouldn't help a publisher on that kind of organization.